**Q: New to the TypeScript Claude Agent SDK here. A background task stopped and I can't tell whether my code caused it. Also, would I even know if one of my hook callbacks timed out?**

Version 0.3.273 of the TypeScript Claude Agent SDK added a signal for each case.

When a worker process restart stopped a background task, the `task_notification` message for it carries `reason: "worker_restart"`. Check for that value to identify stops caused by a restart.

For hooks, the release added a one-line transcript notice that appears when the SDK host's `Stop` or `SessionStart` hook callback times out. The notice is shown once and not repeated until the host answers again, so a single line can stand for several timeouts in a row.